**Choosing a demo close to your own industry**

A product manager at a regional concert promoter wants to see how a customer-facing assistant and a back-office assistant could work over the same inventory before she pitches the idea to her director. A generic online shop would not persuade him.

Anthropic's GitHub repository anthropics/commerce-agents has an `examples/` directory with four vertical demos. Each one runs both of the repository's agents over one catalog: the shopping agent, which a business embeds in its app for customers, and the merchant agent, which staff use to run the back office. The four are `retail/` (ACME), `travel/` (ACME Travel), `telecom/` (ACME Mobile) and `entertainment/` (ACME Tickets).

For a ticketing business, `entertainment/` is the nearest match. She should tell her director that ACME is a fictional company, as is every brand, product and person in the demos.